**What kind of dollar is on this chart?**

Drafting next year's budget for a library's catalog-tagging tool, a developer copies cost figures from Anthropic's "Optimizing for cost and intelligence" guide into a column titled "amount billed."

That title is wrong for some of them. Unless noted, the guide's costs are US dollars at the list prices in effect when each benchmark ran, so each figure belongs to the pricing of its run date. A chart labeled "notional USD" is a calculation: it takes each request's token counts and prices them at those rates. It does not report invoices.

The developer should rename the column, record the benchmark and run date beside each value, and check for noted exceptions. One exception is the set of Claude Sonnet 5.5 figures from September 24, 2026, which use the model's current cache-read price of $0.10 USD per million tokens.